Who manages the conversation decides whether Claude Fable 5.2's prefix check, which returns a 400 error for thinking blocks sent after edited content, creates work for you. Claude Managed Agents, the Claude Agent SDK, Claude Code and claude.ai users have none. Developers who assemble `messages` themselves leave `system` and `tools` fixed all session, shrink context through context editing or server-side compaction, and deliver new instructions or tool changes as mid-conversation system messages where supported. They also only ever add to the end, keeping the history append-only.